**I'm going to loop over all our plugins and fetch the shares for each. I assume every endpoint and every key gets its own rate limit?**

Neither assumption holds for the Claude Plugins API, which is a Claude Enterprise feature. List Plugin Shares (`GET /v1/organizations/plugins/{plugin_id}/shares`) is limited to 300 requests per minute, and that allowance belongs to the organization in which the key was created. For a key that has no organization of its own, the parent organization's allowance is used.

The same 300 per minute is shared across all Plugins API `GET` requests and validation requests, so your other Plugins API reads count against it too. Setting `limit` to its maximum of 100 items per page cuts the number of calls needed for a Plugin with many shares.